**How to set the scope and fetch gaps with tres-recon-gaps**

The tres-recon-gaps skill, part of the TRES Finance plugin for Claude Code, gives Claude these instructions for the opening part of a reconciliation session. A reconciliation gap is the difference between the ledger balance and the on-chain balance.

1. **Settle the date before fetching anything.** TRES Finance reconciliation queries are scoped to one date through the `endDate` parameter. Use the date that the user stated. If none was given, assume today's date and tell the user, in the skill's wording: "I'll fetch reconciliation gaps for today (YYYY-MM-DD). Let me know if you want a different date." Dates are written in ISO format, `YYYY-MM-DD`, throughout.

2. **Note any assets the user named.** This filter is optional, and it is applied after the fetch.

3. **Run the GraphQL `reconciliation` query.** Always pass the confirmed `endDate`, and fetch up to 200 at a time.

```graphql
reconciliation(limit: $limit, offset: $offset, endDate: $endDate)
```

```json
{"limit": 200, "offset": 0, "endDate": "<confirmed-date>"}
```

4. **Apply the asset filter.** When the user named assets, for example "just BTC", keep only the rows whose `asset.symbol` matches a requested symbol, ignoring case. When no assets were named, keep and display every gap.

5. **Read the sign of each gap.** The `gap` field is defined as follows:

```
gap = calculatedBalance − historicalBalance
```

A positive value means that the ledger holds more than exists on-chain. A negative value means that the ledger holds less.